Three departments of a city water utility each run a Git host under one parent domain, and the newest serves on port 8443. The operator hopes that a single pattern with an asterisk will let agents reach them all.

Self-hosted Claude Managed Agents has no such shortcut. `git.allowed_hostnames` (`CMA_GIT__ALLOWED_HOSTNAMES`) names the Git hosts that a session's repositories can be on, and it compares hostnames exactly. Wildcards aren't supported, and listing the parent domain does nothing for its subdomains, so each host gets its own entry.

Ports follow a similar rule. A bare entry such as `meters.example.com` allows port 443. An entry that names a port, such as `git.example.com:8443`, allows that one port instead. The setting has no default, and until the utility sets it, the server accepts no repositories from any host.